**I'm new to HR tooling. Who is Windmill built for, and why would I connect it to Claude?**

According to the Windmill HR listing in the Claude marketplace, Windmill is "the AI-powered performance review platform for People Ops teams." The listing says the Windmill HR connector brings the whole review workflow into Claude, so you make requests in ordinary language and skip the dashboards. Its phrasing is "Instead of clicking through dashboards, just ask." One of its suggested prompts shows the idea: "Who hasn't finished their reviews in the Q3 cycle?"